**Harness-written countdowns versus task budgets on Claude Sonnet 5.5**

A harness-written countdown is a token or budget figure that your own code adds after tool results. Leave it out of interactive Claude Sonnet 5.5 sessions in which users can type mid-turn, because it can cause the model to misread genuine user messages as prompt injection. Task budgets, a beta feature, insert a comparable countdown and have not been observed to cause the problem. If the misread does appear in a session that has a task budget set, try running the session without it.